`isLocalDevMcpEnabled`, a setting for third-party (3P) deployments, changed in Claude Desktop v20.24353.0 (2027-01-05). Even when it is `false`, the local MCP servers of plugins that the organization requires or installs for all users start in Code sessions. To keep those servers off, an administrator also has to set `allowedPluginMcpServers`, bearing in mind that it limits remote servers in Code sessions too.